**`/big-bets [area or idea]` in Claude Code**

`/big-bets` starts a cloud session that looks for the work that could make or save you the most money. The argument, an area or idea, is optional. The command requires Claude Code v2.1.354 or later. It is rolling out gradually, so type `/` and check whether your command menu lists it.

```
/big-bets
```